Going without identifiable conversation data is worth it, in Ai-jen Poo's view, because worker organizations are "one of the last institutions that working people actually do trust." Her organization can still follow the themes that workers raise, since it built systems that anonymize and aggregate their conversations, and it also has a zero-data retention agreement with Anthropic. These choices form the privacy design of Ask Aya, the Claude-based support tool of the National Domestic Workers Alliance, which Poo co-founded.